**When adverse event collection starts in Anthropic's clinical trial protocol skill**

Anthropic's clinical trial protocol skill, in its Step 4 guidance (`04-protocol-operations.md`), offers two possible starting points for collecting adverse events (AEs): the time of informed consent or the first dose of study intervention. The protocol has to specify which one applies. The guidance also covers pre-treatment AEs, meaning those that occur after consent but before the first dose, and has them captured as baseline conditions in the participant's medical history.